**On-call runbook: a rise in blocked tool calls under the `auto` policy in Claude Managed Agents**

Use this runbook when agents whose tools have the permission policy `{"type": "auto"}`, which lets the server evaluate every call, stop getting calls through.

**Step 1. Group the events.** Take the affected tool-use events and count them by two values: the top-level `evaluated_permission` and `evaluation.evaluated_permission.reason_code`.

**Step 2. Interpret each group.**

| Outcome | `reason_code` | What took place |
|---|---|---|
| `"deny"` | `high_risk` | The server judged the call high-risk and refused it. |
| `"ask"` | `indeterminate` | The server reached no determination and paused the call for your approval. |
| `"deny"` | `indeterminate` | The server reached no determination and did not hold the call for approval. |

**Step 3. Act on the group.**

- For `high_risk`, read the event's `input`. A `bash` call with `{"command": "rm -rf /workspace/reports"}` is an example of a call that can be reported this way.
- For `"ask"`, confirm that your client is answering with `user.tool_confirmation` events.
- For `"deny"` with `indeterminate`, do not assume that the agent tried something dangerous. Such a denial can occur because the organization is out of credits or has reached a spend limit, so check those. They are examples of causes, not a complete list.

**Step 4. Handle unfamiliar values.** A `reason_code` or `evaluation.type` outside this table should not break the client. Record it and carry on.

**Step 5. Communicate.** Keep the raw codes in the audit trail. Write separate wording for end users, since reason codes are meant for client logic and are not display text.